"Forget the pond, how's the rest going?" a user types into a garden-design app while the agent is pricing pond liners. The pricing call carries on, and no reply appears.

Both effects are expected in a Claude Managed Agents session with async tools. A `user.message` sent while calls are open doesn't answer or cancel them, except after some stops, so the liner call still needs its result. The agent might reply before those calls end or after, or wait until a script gives output.

The reply may also be invisible: text in a response that also starts a script or waits for one might have no `agent.message` event. The app shouldn't promise an instant answer after each message. When the user wants a status, send a message that explicitly asks for a report, which makes one more likely while scripts are open.